**Question:** Why am I told to write down the old fingerprint before doing anything else when replacing a setup-created CA on a Claude Enterprise MCP tunnel? Feels like busywork.

**Answer:** That record is how you resume if the work is interrupted. Printing and recording the fingerprint of the old certificate authority (CA) is the first step, and a partway-done replacement continues with that recorded value.

It matters most when setup stops at the tunnel's limit of two certificates. Don't begin the procedure again in that case. Make room, then pick up at the **Run setup** step using the old fingerprint from your records. The same fingerprint later lets you confirm that the CA changed and tells the Owner which CA to revoke under **Certificates**.